Users want a product that works consistently, and they probably don't care whether a fancy agent (Claude planning how to use a set of tools) sits behind it. Solving problems reliably is the engineer's main goal. For applications on the Claude API, this leads to a general recommendation: keep agents for cases that truly require them, and wherever possible use a predefined series of calls to Claude, known as a workflow.